**Retrospective: Pinning `anthropic` 1.x from a Sandbox with No Network**

**What we were doing.** An engineer was upgrading a report generator from 0.x to 1.x of `anthropic`, the Python SDK for the Claude API, inside a development sandbox that had no outbound network access.

**Where it stalled.** The rule before writing a 1.x pin is to confirm that such a release is published, so that the requirement can be installed. The usual check is:

```bash
pip index versions anthropic
```

It could not reach the index. The engineer tried the alternative, which reads PyPI's JSON directly and exposes the versions as the keys of `releases`:

```bash
curl -s https://pypi.org/pypi/anthropic/json
```

That needs the network too.

**What was done.** The engineer wrote the fallback for this situation, `anthropic>=1,<2`, into `requirements.txt` and listed it in the upgrade report as an unverified pin.

**What was missed.** The repository also had a `setup.cfg` that still required 0.x. An SDK upgrade covers dependency manifests and lockfiles along with the code, and the full set to look for is `pyproject.toml`, `requirements*.txt`, `setup.py`/`setup.cfg`, `Pipfile`, `uv.lock` and `poetry.lock`.

**What we do now.** We distinguish three outcomes of the version check:

- The check works and shows 1.x releases: use the newest of them.
- The check works and shows no 1.x release: stop and report it, without writing a requirement that cannot be installed.
- The check cannot run: write `>=1,<2` and say plainly that it is unverified.